To keep database rows small, a flight-delay research agent saves only the visible text and tool calls from each reply. Blocks of type `thinking` with nothing in them look like junk, so a filter discards them, and any others get moved to the front.

That filter has to go before the agent runs on Claude Opus 5.6. Every thinking block must be sent back in its original position. Empty ones count, and `thinking` blocks are empty by default on this model. Progress updates count too: these are the `thinking` blocks that hold text written between tool calls.

The safe method is to store the assistant message exactly as the Messages API returned it and echo that copy when returning tool results. On Claude Opus 5.6, thinking blocks that are edited, reordered, or partly dropped return a 400 error.